**Lower cost and shorter waits on repeated content**

An application that sends Claude the same long document several times through Amazon Bedrock can pay less and wait less on the repeat requests. The saving comes from Claude reusing computational work that was stored when the document was first processed. Any request that draws on such stored work runs both more cheaply and more quickly. Prompt caching is the name of the feature that provides this, and it helps only when content actually repeats.